The seven-role CloudFormation template for Enterprise Frontier Safeguards (EFS) on Claude Platform sets up a customer-held Amazon S3 bucket along with seven AWS IAM roles: ingest, read, maintenance, media-erasure, verify, transcripts and review. Each role is named `anthropic-efs-${RoleDigest}-<purpose>`, where `${RoleDigest}` is a value the template substitutes and the suffix is the role's job. The copy that Anthropic publishes in its documentation shows every role's full policy and is meant for review only. A customer runs only the file supplied through the **Connect storage** dialog box.

```yaml
RoleName:
  Fn::Sub: "anthropic-efs-${RoleDigest}-ingest"
```